Both the mobile and web backends of a solar-panel monitoring product import the same meter-reading tool definition. Mobile requests declare the code execution tool as `code_execution_20260521`, while web requests still use `code_execution_20260120`. Someone proposes a build step that rewrites the shared definition for each backend.

No rewrite is needed. The Claude API's `allowed_callers` property, which lists who may call a tool, accepts both `"code_execution_20260120"` and `"code_execution_20260521"` and treats them as interchangeable. A request using either code execution tool version satisfies a tool that lists either value, so this shared line serves both backends:

```json
"allowed_callers": ["code_execution_20260521"]
```

The other string would work equally well. In responses, the caller is always tagged `code_execution_20260120`, whichever of the two versions the request declared.